**"Unknown command" replaced for disabled commands in Claude Code 2.1.326**

"Unknown command" was the message Claude Code showed for commands that were turned off in a given setup. Version 2.1.326 (November 16, 2026) replaced it with an explanation of why the command was unavailable. The improvement covered commands that were off because of the user's provider, their sign-in, or an environment variable such as `DISABLE_TELEMETRY`.